**Testing a Zoom App's UI without the Zoom client**

To check a Zoom App's interface in a browser outside Zoom, the code has to detect where it is running. With `zoomSdk` imported from `@zoom/appssdk`, it tries `await zoomSdk.config({ capabilities: ['getMeetingContext', 'getUserContext'], version: '0.16' })`. If the call returns, the app is inside Zoom. If it throws, the catch block calls a function that draws the UI from sample data:

```javascript
function initBrowserPreview() {
  const mockMeeting = { meetingID: '123456789', meetingTopic: 'Test Meeting' };
  const mockUser = { screenName: 'Dev User', role: 'host' };
  renderApp(mockMeeting, mockUser);
  console.log('Running in browser preview mode');
}
```

The Debugging Guide in the Zoom plugin for Claude calls this browser preview mode.